**Apply and Run**

Apply and Run are consecutive stages of every round in the `/claude-api hillclimb` loop, which improves a Claude-powered app by changing it and re-scoring it on a fixed eval. Apply makes the round's one change in the actual files of the codebase. Run then executes the entire eval: all cases, each repeated the chosen number of times (the rep count). Because the whole set is scored every round, any score in the history can be compared directly with any other.